Platform modernization, as described in Anthropic's Code Modernization Playbook, is the use of agentic coding solutions to transform legacy platforms into modern, scalable architectures. The playbook gives two examples. Scheduled processing scripts convert to serverless functions that scale automatically based on demand. On-premise systems migrate to Kubernetes clusters that provide resilience through container orchestration.